System prompts, memory content and inline skill files are readable as plain text by whoever can open the state of a configuration that uses Anthropic's Terraform provider, which is in beta. Two habits follow for a team managing Claude Managed Agents this way. First, choose a state backend that offers both encryption and access control. Second, pass secrets through the provider's write-only arguments. Those carry the `_wo` suffix, and write-only secrets work only on Terraform 1.11 or a newer release.